Personal keys and service account keys are both types of one kind of Claude Platform key: the kind that code sends to call Claude through APIs such as Messages. Someone looking for it in the Claude Console finds a shorter label, since the Console calls it an "API key" and shows it on the **API keys** page. Its full name, which distinguishes it from an Admin API key, is Developer API key.